Switching transcript detail and switching focus view became two separate actions in Claude Code with release 2.1.110. Moving between the normal and verbose transcript stayed on the `Ctrl+O` shortcut, which from then on did only that. Turning focus view on or off moved to a newly added command, `/focus`.